**The prefix check ignores tool position**

Preserved thinking's prefix check confirms, on the Claude API, that the conversation ahead of a replayed `thinking` block matches what was there when the block was minted. For tools it looks at each definition (name, description, `input_schema`) and at which plain tools are present. Position in the list does not matter. A Claude Fable 5.1 request may send the same definitions in another sequence and earlier thinking stays valid. The allowance covers order only, because editing a definition or adding or removing a plain tool still breaks the check.